Before she blocks out time on her calendar, an engineering lead wants to know what happens, in order, when a teammate links the team's private MCP server to Claude from a single machine.

In Anthropic's mcp-tunnels plugin, the `/create-docker-mcp-tunnel` command runs eight steps:

1. Preflight checks the tools and outbound connectivity.
2. The user creates the tunnel in the Claude Console.
3. OpenSSL generates a certificate authority (CA) and a server certificate.
4. The user registers the CA in the Console.
5. The command sets up the upstream, meaning the MCP server behind the tunnel.
6. It writes the proxy config and the Compose file.
7. It starts the stack and verifies it through the logs.
8. It shows how to call the server from Claude.

Steps two and four need the teammate in the Console, while the command runs the setup work in between.